A furniture maker is consolidating its showroom tools. The script deletes 40 old plugins and then withdraws 35 group permissions, all within a minute, and it gets throttled partway through. Its author assumed that only uploads were metered.

Both kinds of call draw on one budget. The Plugins API for Claude Enterprise organizations allows 60 write requests per minute per organization, and all of these count as writes:

- Creating a plugin or a version
- Changing the served version (the one members receive)
- Deleting
- Setting or removing an installation setting (who can use a plugin)
- Updating a marketplace

His 75 calls exceed the limit by 15. Spreading the job over at least two minutes keeps it under 60, as long as the organization's other tools leave room. A request over the limit returns `429 Too Many Requests`, and its `retry-after` header gives the seconds to wait before retrying.